Application code started a Claude Managed Agents session, and now someone at a shell needs to intervene in it. They want the history so far, a live feed of what follows, and the ability to message the agent, stop it, or rule on a tool call held for approval. The `ant` CLI gives them all of this through `ant beta:sessions connect <session-id>`. A `terminated` or archived session can still be opened this way, though only for reading.